# Design note: what a Claude Tag credential timeline can show

We want a timeline of changes to credentials and domain entries in our Claude Tag Bundles, built from the Activity Feed. The Claude Tag API is in beta for Claude Enterprise organizations only, and the feed records changes while the Compliance API is on. Two event families matter: credential events, and rule events, where a proxy rule is a domain entry or the hosts and paths that get a credential.

**Field labels.** `ccr_agent_proxy_credential_updated` reports changes in `updated_fields`. Two names match the credential's own fields, `display_name` and `auth`. The third differs: `allowed_hosts` is reported as `host_constraint`, and the timeline maps it back.

**Path edits.** An edit that touches only `path_prefixes` leaves no credential event behind. Its sole trace is `ccr_agent_proxy_rule_updated`, so the timeline consumes rule events too and links them through `injected_credential_id`.

**Content that is never present.** Neither family carries a secret, the text of a path prefix, or the text of a path pattern. The timeline therefore has no before-and-after view of paths. For current path text, we read the credential or domain entry itself.

**Content that depends on encryption.** When an organization uses a customer-managed encryption key, or couldn't be checked for one, these events hold their IDs and lose the details. Fields such as `updated_fields`, `hosts`, and `methods` arrive empty no matter what changed. An empty `updated_fields` is rendered as "details not included", never as "nothing changed".

The same condition affects plugin changes on the Bundle. In `ccr_agent_proxy_profile_updated`, `plugin_ids_added` and `plugin_ids_removed` can both be empty, with `plugin_ids_incomplete` set to `true`. If plugin rows are added later, they get the same rendering.